**Delete** removes a custom skill you uploaded to Claude. The steps are:

1. Click the skill in your skills list to view its details.
2. Disable it with the toggle in the upper right corner.
3. Click the "..." button next to the toggle and select "Delete."
4. Click "Delete" in the confirmation prompt.

Re-uploading the file adds the skill again if you change your mind.